**Q: I pay for Claude Pro and mostly use it for writing and research. A friend keeps mentioning Claude Code. What is it, and would I need a second subscription?**

No second subscription is needed. Claude Code is a coding tool that puts Claude models in your terminal or a supported IDE, so you can hand off complex coding tasks while keeping transparency and control over the work. An individual Pro, Max, or Ultra plan is a single subscription that covers two products: Claude on the web, desktop, and mobile apps, which suits writing, research, and analysis, and Claude Code, which suits terminal-based coding workflows. Members of a Team or Enterprise organization should follow the separate guide "Use Claude Code with your Team or Enterprise plan."